Two teammates at a recruiting agency compare notes on their interview-booking tool. Both got the same Zoom error number, yet one was told credentials were absent and the other that something about the request type was absent. They wonder which of them misread it.

Neither did. In the OAuth error reference of the Zoom plugin, a partner-built Claude plugin for Zoom integrations, error 4706 carries two messages.

"Client ID or client secret is missing." means the app's credentials are missing either in the header or in the request parameter. The fix is to verify that the client ID and client secret are entered correctly in the header or request parameter.

"Missing grant type." means OAuth requires a grant type, the value naming the authorization flow, and it is missing in the header. The fix is to verify that the grant type is entered in the header.